Reading a Claude Tag Bundle credential back shows its `display_name`, `allowed_hosts` and `path_prefixes`, but not its secrets. A bearer header's `value`, a Basic authentication `username` and `password`, and a Google service account `key` are accepted in requests and left out of responses. In the beta Claude Tag API for Claude Enterprise organizations, that omission happens inside the returned `auth` object.